A session reaching its budget, an outcome evaluation ending and a session being updated each have an event type in the Claude API's webhooks (beta). The budget case is `session.budget_reached`, the evaluation case is `session.outcome_evaluation_ended`, and the update case is `session.updated`. Beyond `type`, the data of all three consists of four string IDs: `session_id`, `organization_id`, `workspace_id` and `id`. Code that needs the affected session should take it from `session_id`, since the generic `id` inside `data` is deprecated.